**Before sending agent telemetry to a SIEM**

A retention or privacy review that has a view on storing prompt content in the SIEM, the security team's investigation system, should reach it before the telemetry stream is enabled. Jason Clinton, Anthropic's Deputy CISO, gives this advice in "Zero risk isn't the job: a CISO's guide to agentic AI," and the reason is a difference in defaults between two products. In Claude Code, prompt content appears in OpenTelemetry output only when it is opted into. The product that sends prompt content in its OpenTelemetry output by default is Claude Cowork.